**Self-test: four questions on running each Managed Agents session in its own sandbox**

The setting for every question is Claude Managed Agents (beta) with self-hosted sandboxes. A host process claims work items from the environment's queue and launches one sandbox per session, and a worker in that sandbox runs the session. The "secret" is the credential that Anthropic issues for that session.

**1. A bash script is started by `ant beta:worker poll --on-work`. Where does it find the secret? What about code that uses an SDK poller?**

The script reads the `secret` field of the work item JSON on its standard input. Poller code reads the `secret` field (Go: `Secret`) of each claimed work item. Not every work item carries one, which is why a Python launcher writes `work.secret or ""`.

**2. A sandbox holds `ant` CLI 1.32.0, receives only the secret, and needs memory stores. Is that version enough?**

No. Version 1.32.0 can run on the secret alone, but using memory stores that way takes 1.33.0 or later. The worker needs the secret for mounting memory stores as well as for authenticating.

**3. Why does Python host code pass `auto_stop=False` to `client.beta.environments.work.poller()`?**

Each work item is handed to a separately launched sandbox, and that sandbox owns the stop call.

**4. Which credential is missing from this Python sandbox entrypoint?**

```python
from anthropic import AsyncAnthropic
from anthropic.lib.environments import EnvironmentWorker

async with AsyncAnthropic() as client:
    worker = EnvironmentWorker(client, workdir="/workspace")
    await worker.handle_item()
```

None is missing. The client needs no credential of its own, because `handle_item()` with no arguments reads the forwarded `ANTHROPIC_*` variables and authenticates with `ANTHROPIC_WORK_SECRET`. The agent's commands can read that variable, so set it only for the matching session's sandbox and never log it.